To find out what a third-party chart would create, a developer on a veterinary-clinic scheduling app has been installing it on a scratch cluster and listing the objects afterwards. She now wants Claude to reach the app's appointments MCP server through MCP tunnels on Claude Platform (research preview), and she would like to skip the scratch cluster.

The Anthropic MCP tunnel Helm chart can be rendered to a file before anything is installed. Once `values.yaml` is edited, she runs:

```bash
helm template mcp-tunnel \
  oci://us-docker.pkg.dev/anthropic-public-registry/charts/mcp-tunnel \
  --version 2.1.0 \
  -n mcp-tunnel \
  -f values.yaml > rendered.yaml
```

`rendered.yaml` holds the manifests, ready for whatever vetting her organization applies. She does not need a different command for each provisioning mode. It is identical with programmatic access, where the chart authenticates through Workload Identity Federation, and without it, where she supplies the credentials herself.